**`failed` caused by an attestation the response omits**

The `status` `failed` with a `null` `attestation` can come from a hidden attestation in the Claude Compliance API Security posture response. An automatic control whose check fails and which has a Completed attestation in effect gets `status` `failed` and `rating` `failed`, even where the check alone would give `review`. The Security posture page shows that same control as Passed. A Failed (`control_failed`) attestation in effect produces `failed` on a manual control, and also on an automatic control whose check passes. In all these cases the attestation itself is never shown.